**Hi all! I have a PHP support bot on the Claude API with a `send_email` tool. I push Claude's message back into the runner when I want to skip the send, but the email goes out regardless. What am I missing?**

The tool results. In the PHP SDK's tool runner (beta), pushing only the assistant turn leaves the tools running. A take-over, where you answer the calls in place of the runner, needs a second message:

```php
$runner->pushMessages(
    ['role' => 'assistant', 'content' => $message->content],
    ['role' => 'user', 'content' => $toolResults]
);
```

Fill `$toolResults` with a `tool_result` for every call in `$message`, including calls other than `send_email`. Only then is the function stopped. Cap the number of turns as well. Alternatively, check inside the tool's run function and return a "user declined" result.